For meeting transcription, Fireflies is the tool with an included MCP server in the product-management plugin from Anthropic's knowledge-work-plugins repository. Three alternatives are named for the same purpose: Gong, Dovetail and Otter.ai. Inside the plugin's files, the tool connected in this category goes by the placeholder `~~meeting transcription`.